**Forum Answer: "My PDF arrives as an InputStream. Must I write it to disk before sending it to Claude?"**

> My Java web handler receives invoices as streams. Every Claude Files API upload I have seen starts from a path. Do I need a temp file?

No temp file is needed. In the Claude Java SDK, the `file` setter on `FileUploadParams.builder()` accepts three kinds of input: a path such as `Paths.get("/path/to/doc.pdf")`, an `InputStream`, or a `byte[]`. Hand it the stream you already hold. Here `client` is your SDK client and `invoiceStream` is the `InputStream`:

```java
import com.anthropic.models.files.FileMetadata;
import com.anthropic.models.files.FileUploadParams;
import com.anthropic.models.messages.DocumentBlockParam;

FileMetadata meta = client.files().upload(
    FileUploadParams.builder()
        .file(invoiceStream)
        .build());

DocumentBlockParam doc = DocumentBlockParam.builder()
    .fileSource(meta.id())
    .build();
```

The upload returns a `FileMetadata`, an object that describes the stored file. Its `id()` string is the part to keep. Passing it to `.fileSource(...)` produces the document block through which a message refers to the invoice, and the same string is what `client.files().retrieveMetadata`, `.download` and `.delete` expect later.

Two cautions apply. First, check your dependency version: this code sends no beta header, which works on SDK 2.56.0 or later. On those versions `.upload(...)`, `.list()`, `.delete(String fileId)`, `.download(String fileId)` and `.retrieveMetadata(String fileId)` all sit under `client.files()`. Second, the sample sets no expiry, but if you add one at upload, a message whose document block points at the file after it has expired will fail. That failure does not make expiry a guaranteed-deletion control.